The troubleshooting guide in the example Kubernetes Operations skill (enterprise-devops sample plugin, plugin-dev, anthropics/claude-plugins-official) gives a check, a symptom and a fix for each common issue. For pods not starting, describe the pod, look for image pull errors or resource constraints, and verify the image name or increase resources. For a service that is not reachable, list services and endpoints, look for no endpoints or a wrong selector, and verify that pod labels match the service selector.

```bash
kubectl describe pod <name>
kubectl get svc
kubectl get endpoints
```